Hannah edits a recipe magazine and keeps the house style notes in a store that several agents consult. She wonders whether those agents can alter the notes or only look at them.

Each memory store attached to a Claude Managed Agents deployment has an access mode, and the Anthropic Terraform provider shows it through the `anthropic_beta_deployments` data source. In a deployment's resources, `items.resources.memory_store.access` is a string with two available values, `read_write` and `read_only`. The default is `read_write`. With `read_only`, the store is mounted as a read-only filesystem.

The default matters for Hannah: if nobody set the mode, the store is attached as `read_write`. She asks the engineer who runs Terraform to list the deployments and report `access` for each attachment of the style store. The data source attribute is itself read-only, so it reports the mode without changing it.